**I'm tired of IP validation errors from our MCP tunnel proxy on Claude Platform. Any harm in putting `0.0.0.0/0` in `upstream.allowed_ips` for production?**

Yes, avoid it anywhere beyond local testing. An entry of `0.0.0.0/0` disables the proxy's protection against SSRF (server-side request forgery) entirely. In MCP tunnels (research preview), that protection is the reason the proxy dials only the RFC1918 private ranges by default: `10.0.0.0/8`, `172.16.0.0/12`, and `192.168.0.0/16`.

For production, take the address shown in `IP validation failed: <ip> is not a private address`, confirm that it is legitimate, and add the narrowest CIDR covering it. Include the private ranges your other upstream MCP servers use, because `allowed_ips` replaces the default.